**Glossary: five identifiers a Go developer meets in Claude Managed Agents**

The entries apply to the beta Managed Agents API as exposed by the Anthropic Go SDK.

**`ANTHROPIC_WEBHOOK_SIGNING_KEY`** is the key behind webhook verification. When a handler calls `client.Beta.Webhooks.Unwrap(rawBody, r.Header)`, the SDK checks the delivery's signature with it.

**`CustomToolUseID`** is a field of `anthropic.BetaManagedAgentsUserCustomToolResultEventParams`. It ties a result to the call that prompted it by repeating the ID of the `agent.custom_tool_use` event, a value shaped like `"sevt_abc123"`.

**`evaluated_permission`** appears on a custom tool call event and is the first thing a client inspects, ahead of both execution and reply. The value `ask` means that confirmation must come before the tool runs. The value `deny` means that the call is neither run nor answered.

**`EventDeltas`** is an option set while opening a session's event stream. Its type is a slice of `anthropic.BetaManagedAgentsDeltaType`, and listing `"agent.message"` asks for the partial updates that drive live previews of what the agent is writing:

```go
EventDeltas: []anthropic.BetaManagedAgentsDeltaType{"agent.message"},
```

**`MountPath`** belongs to `anthropic.BetaManagedAgentsFileResourceParams`, the struct that describes an uploaded file mounted into a session. It is written with a wrapper, while its neighbour `FileID` takes a bare string. When a session is created, the struct is placed in `Resources` through the `OfFile` variant:

```go
Resources: []anthropic.BetaSessionNewParamsResourceUnion{{
    OfFile: &anthropic.BetaManagedAgentsFileResourceParams{
        FileID:    file.ID,
        MountPath: anthropic.String("/data.csv"),
    },
}},
```